`client-comms/` is a folder in the Claude for Law School Clinics plugin, which is published as `legal-clinic` in Anthropic's anthropics/claude-for-legal GitHub repository. It holds per-case communication logs. Each case gets one folder, and inside that folder a running `log.md` file tracks every client contact, both incoming and outgoing. The channels it covers are phone, email, text, letter and in-person meetings.